**My plan for removing our Claude Enterprise MCP tunnel is to kill the pods first and tidy up claude.ai afterward. Fine?**

Reverse that. Removal begins in claude.ai, with the connectors. An Owner (the Owner or Primary Owner role) opens **Organization settings > Connectors** at https://claude.ai/admin-settings/connectors and removes each custom connector that points at the tunnel domain. If several connectors use that domain, all of them go.

Only when this first step is complete do you stop the tunnel stack on your cluster or host. Archiving the tunnel and deleting the stored credentials come after that, in that order. If you aren't an Owner yourself, ask one to remove the connectors before you run any commands.